**Five mistaken beliefs about the MCP tunnel Helm chart**

Each belief below concerns Anthropic's chart (version 2.1.0) for MCP tunnels on Claude Platform, currently in research preview. Programmatic access means that a setup component authenticates through Workload Identity Federation (WIF) and provisions credentials. Manual mode skips it.

**"WIF is compulsory."** Teams that would rather avoid WIF set `setup.enabled: false`. The chart then makes no API calls, the setup component stays off, and no cert-renew CronJob is installed.

**"The chart always knows the tunnel domain."** That holds only while `setup.enabled` is true, when the chart takes the domain from the Secret and injects it as a `-tunnel-domain` flag. In manual mode `gateway.config.tunnel_domain` is required, filled with the domain from the tunnel's detail page in the Claude Console.

**"Manual Secrets can use any keys."** Only their names are free. The Secret given in `external.tunnelTokenSecretName` needs a `tunnel-token` key, and the one in `external.serverCertSecretName` needs `tls.crt` and `tls.key`.

**"An empty `tunnel.id` makes a new tunnel at every upgrade."** With programmatic access, the empty value triggers creation during install, and the ID and domain are saved in the `mcp-tunnel` Secret. Upgrades and token rotations pick up that saved ID and never add a second tunnel.

**"The federation rule ID leaks through Helm's release history."** Values under `api.wif.*` identify things and are not secrets, so finding them in release-history Secrets is no risk. The material that needs protection is in the `mcp-tunnel` Secret: the tunnel token and the TLS private keys. Apply your organization's standard Kubernetes Secret practices to that namespace.